# Decision guide: does LinkedIn Hiring Pro fit the hiring task?

LinkedIn Hiring Pro, a plugin in the Claude marketplace, has a narrow purpose. According to its listing, it helps eligible LinkedIn members draft, review, and post a single free LinkedIn job from Claude. The questions below sort tasks into those it handles and those it does not.

**Is the goal one new, free job post?** This is the case the plugin is built for, provided the person posting is an eligible LinkedIn member.

**Does the role call for a paid or promoted listing?** The plugin is the wrong tool, because it does not create paid or promoted jobs.

**Is there an existing job to change or take down?** Editing and closing existing jobs are both outside what LinkedIn Hiring Pro does.

**Is the work about the people who applied?** Managing applicants is also excluded.

**Could the company or location match more than one entry?** That is within scope. The plugin's connector, meaning its link between Claude and LinkedIn, can resolve ambiguous company and location matches.

**Is work-email verification required?** When it is, the connector can complete it.

**Does the poster want to know what happened to the job?** The connector can show one of two states: live or under review. Showing status is different from changing the job, since the plugin can report where a posting stands but does not edit or close existing ones.